To see what a Website Auditor report looks like without an API key, a user can request a sample from the plugin, with no setup involved. The Claude marketplace listing says this sample is a complete report whose shape exactly matches the output of a real audit. It is an example only, since an audit of one's own site depends on a subscription. The tool that returns it is `get_sample_audit`.